**Q: I uploaded a bad revision of one of my skills. Can I remove only that revision through the Claude API and leave the others alone?**

Yes. The Claude API has a Delete Skill Version endpoint that deletes one version of a skill. Send an HTTP `DELETE` request to this path:

```
DELETE /v1/skills/{skill_id}/versions/{version}
```

Two values go into the URL. `skill_id` names the skill that owns the revision, and `version` picks out the specific version to remove. Both are strings. When the call succeeds, the API answers with HTTP 200 and a `DeletedSkillVersion` object whose `type` is `"skill_version_deleted"` and whose `skill_version_id` tells you which version was deleted.